"How long did the server tell us to wait?" asks the on-call engineer for an antiques auction site, where a Java service writes lot descriptions with the Claude API. The failure log holds only a stack trace, with nothing from the error response itself.

In the Anthropic Java SDK, each exception for an API error response extends `AnthropicServiceException`, and that class has a `headers()` method that exposes the response's headers. Calling `values(...)` with a header name returns that header's values as a list, not as one string:

```java
try {
    Message message = client.messages().create(params);
} catch (AnthropicServiceException e) {
    System.out.println(e.headers().values("retry-after"));
}
```

The SDK already consults `retry-after` itself: by default it retries certain errors up to two times, waiting as long as that header says or using a short exponential backoff. Reading the header in the catch block puts the value in the engineer's log.